**Code review: `vertex-raw-predict` gateway settings for a self-hosted Claude Managed Agents server**

The change connects a Kubernetes install to a model gateway that the team runs. The gateway takes one long-lived key and accepts the `rawPredict` format of Claude Models on Google Cloud (Google managed).

```yaml
inference:
  provider: gateway
  gateway:
    url: "https://llm-gateway.example.com/v1/projects/my-project/locations/global/publishers/anthropic/models/{model}"
    format: vertex-raw-predict
    model_map:
      claude-opus-5-6: "claude-opus-5-6:rawPredict"
  credentials:
    supplier: env
    env: { var: HTTPS_PROXY }
```

**Provider and format: approved.** `provider: gateway` with `vertex-raw-predict` matches this gateway. The other two formats, `bedrock-invoke` and `anthropic-messages`, serve gateways that take InvokeModel or Claude API requests.

**`url` and `model_map`: change required.** The suffix is in the wrong place. The URL must end in `/{model}:rawPredict`, and map values may not contain a colon. Append `:rawPredict` to the URL and use `"claude-opus-5-6"` as the value.

**Variable name: change required.** The server chart refuses names that it or the server uses for another purpose, and `HTTPS_PROXY` is one. Use `LLM_GATEWAY_KEY`, which fits the permitted capital letters, digits and underscores. Naming a variable rather than writing the key is correct.

**Missing `send_as`: please confirm.** As written, the key goes out as `Authorization: Bearer <key>`. If the gateway reads `x-api-key`, add `send_as: { header: x-api-key }` to `credentials`. Either way, the server sends the gateway's own credential and obtains no Google credential.

**Rollout order.** Add the key to the `cma-server-upstream` Secret under the new name before `helm upgrade`, since a new server pod can't start without it. If the server values file sets `earlierNames: true`, the Secret's name differs.